**Q: I hit `compaction_unavailable` on the Claude Messages API. My reading is that it's a temporary server issue and I can simply send the request again. Is that right?**

Yes, retrying is the correct response. Compaction summarizes conversation content into a `compaction` block, and `compaction_unavailable` means that it could not be completed for a transient server reason. The Claude Messages API returns this code with HTTP status 529. That status separates it from the compaction errors that come back as HTTP 400, such as `compaction_block_misplaced` or `compaction_signature_invalid`, which describe something in the request. For `compaction_unavailable`, the remedy is just to retry the request.